Having accepted the Enterprise Frontier Safeguards terms isn't enough for a Claude Platform vendor to offer zero data retention (ZDR) on Covered Models to customers who apply to Anthropic. An admin has another set to accept in the Verification Portal, with the account team's help if it isn't visible. The vendor then confirms that access is on, while each customer's traffic stays put until its approval. That set is the Platform Zero Data Retention terms.